Oskar owns the search code, but he wasn't the one who asked Claude to fix the bug in it. Reading the draft pull request, he sees that the fix is in the caller when he would put it in the shared helper. He wonders whether he has to find the original requester or start a new request.

Neither step is needed with Claude Tag. Anyone in the thread can ask for a change or a different approach, and they can do so without tagging Claude again. Oskar replies in the same thread: "Move the fix into the shared helper instead." Claude updates the same pull request. An engineer still reviews the changed code and decides whether it merges.